**Briefing: sharing Claude Skills across an organization**

*Status as of November 19, 2025.* Skills are custom instructions that extend Claude's capabilities for specific tasks or domains. When Anthropic published its article on creating Skills on that date, Skills in Claude.ai were individual to each user. Org-wide management and sharing capabilities were described as coming soon. Individual Claude.ai users were told to enable Skills in Settings → Features and create a first project at claude.ai/projects.

*Core recommendation.* Anthropic suggests a shared document repository of skill specifications, whatever the size of the team. It presented this as a way to prepare for the upcoming features while establishing governance practices.

*Smaller teams.* A template with four parts is the advice: name, description, instructions and version info.

*Medium to large teams.* These should establish a skills governance process:

- Designate a skill owner for each domain, such as finance, legal and marketing.
- Maintain a central wiki or shared drive as the skill library.
- Include usage examples and common troubleshooting for each skill.
- Version the skills and record changes in a changelog.
- Schedule quarterly reviews to update or retire outdated skills.

*All team sizes.* Anthropic lists five further practices. Teams should document the business purpose of each skill and assign clear ownership for maintenance and updates. They should create onboarding materials that show new members how to implement shared skills. Tracking which skills deliver the most value helps prioritize maintenance effort, and consistent naming conventions make skills easy to find.

*Enterprise customers.* They can work with Anthropic's customer success team to explore additional deployment options and governance frameworks.